To save typing, Jamal considered putting a wildcard in front of `render.py` when granting permission for a script. He maintains his team's tooling and tests their custom skills, which are folders holding a `SKILL.md` instruction file and optional scripts, in Claude Code.

The shortcut is a mistake. Running a skill's script in Claude Code is a Bash tool call that needs permission. Claude runs the script by its absolute path, and `Bash()` permission rules match the whole command line. A rule that names the exact path approves only that script, whereas a wildcard before the path would approve more than intended.

When testing with `claude -p`, which can't stop to ask, Jamal spells out the full path and leaves the `*` after it:

```bash
--allowedTools "Bash(python3 /path/to/my-plugin/skills/render-chart/scripts/render.py *)"
```